The `is-this-a-problem` skill in Anthropic's product-legal plugin (anthropics/claude-for-legal) flags "The model just decides automatically" because automated decision-making without human review is regulated in some jurisdictions. Its catch is "Who's affected? Is there a human in the loop? Where are the affected users?" It also flags "It's AI-generated content", since output IP and disclosure duties vary by jurisdiction and vendor terms, and asks "What's the content type? Does the vendor's ToS address output ownership? Who is the audience?"